A research librarian at an investment firm is asked to collect "everything relevant" on a handful of past takeovers, and she wants a proper checklist. The valuation reference of the initiating-coverage skill, in the equity-research plugin of Anthropic's anthropics/financial-services repository, supplies one for precedent transactions analysis. For each deal she gathers the announcement and close dates, the acquisition price and structure (cash, stock or mixed), the target's financials at the time of the transaction, the strategic rationale and synergies, and the control premium paid over the target's unaffected stock price. The reference also tells her where to look: SEC filings (S-4, 8-K, proxy statements), press releases and investor presentations, and M&A databases such as CapIQ, FactSet and Bloomberg.